Printing what Claude produced in a tool-using conversation can look different from one language to another. TypeScript code can take the final message, walk its `content` array, and log `block.text` wherever `block.type === "text"`. Python code can write `for message in runner: print(message)` over the result of `client.beta.messages.tool_runner(...)`. Both patterns consume the Anthropic SDK's beta tool runner. Here `getWeatherTool` is a tool defined with `betaZodTool()`.

```typescript
const finalMessage = await client.beta.messages.toolRunner({
  model: "claude-opus-5-6",
  max_tokens: 1024,
  tools: [getWeatherTool],
  messages: [{ role: "user", content: "What's the weather like in Paris?" }]
});
for (const block of finalMessage.content) {
  if (block.type === "text") console.log(block.text);
}
```